The batch action, a feature of the Claude API's computer use toolset (`computer_toolset_20260801`), is a brief plan of desktop steps delivered in one response. A model such as `claude-opus-5-6` might return a click, some typing and a screenshot as three `tool_use` blocks side by side. The response shape is the same one that parallel tool use has. The handling differs in one respect: the application executes the blocks one after another, in order, and never concurrently.